`document_index`, `document_title` and `cited_text` are shared by two Claude API citation types: `char_location`, returned for plain text, and `page_location`, returned for PDFs. The first two fields identify the document, with `document_index` counted from 0 across the request's document blocks. `cited_text` supplies the exact text being cited and is left out of the output token count.

```json
{
  "type": "char_location",
  "cited_text": "The grass is green. ",
  "document_index": 0,
  "document_title": "My Document",
  "start_char_index": 0,
  "end_char_index": 20
}
```